# Briefing: token usage vocabulary in the Claude beta organization Analytics API

Token consumption across a date range comes from Get Token Usage By Dimension, an endpoint of the Claude platform's beta organization Analytics API. It breaks the usage out by dimension.

```
GET /v1/organizations/analytics/usage
```

The same API defines several small enumerated types, each with a fixed set of string values.

**Kinds of token.** `BetaAnalyticsTokenType` has five values. Two of them are cache-creation values: `"cache_creation.ephemeral_1h_input_tokens"` and `"cache_creation.ephemeral_5m_input_tokens"`. The remaining three are `"cache_read_input_tokens"`, `"uncached_input_tokens"` and `"output_tokens"`. Four of the five names end in `input_tokens`, and only one refers to output.

**Width of a time bucket.** `BetaAnalyticsTimeBucketWidth` offers three choices: `"1d"`, `"1h"` and `"1m"`.

**Two-value types.** Three further types each have exactly two values.

| Type | First value | Second value |
|---|---|---|
| `BetaAnalyticsSpeed` | `"fast"` | `"standard"` |
| `BetaAnalyticsUsageCostInferenceGeo` | `"global"` | `"us"` |
| `BetaAnalyticsUsageCostSortOrder` | `"asc"` | `"desc"` |

A developer who models these types in a reporting tool needs five cases for token type, three for bucket width, and two each for speed, inference geography and sort order. The cache-creation values are the only token types whose names contain a dot, which separates the `cache_creation` prefix from the rest of the name.